**Q: One of our sitewide Microsoft Clarity rates moved this month, but we also got a lot more phone traffic. How do I tell whether people behaved differently or the audience just changed?**

The `clarity-cohort-mix-decomposition` skill, part of the Clarity Insights Skills - Automations.app plugin on the Claude marketplace, addresses that question. It explains a change in an aggregate Clarity behavior rate by pulling apart two things: the rates within each cohort, and changes in the composition of traffic by device, source or page template. Your rise in phone visits falls under device composition, so the skill would treat it separately from any movement in the within-cohort rates. The listing specifies that the skill does this using a compatible numerator and denominator.